Priya maintains an open-source charting library and keeps a documentation repository open alongside it. She asks Claude Code to answer the review comments on her latest pull request, and one reply fails with this message:

```
a thread ID in this reply belongs to another repository's pull request
```

The problem is the identifier of the review thread. The reply points at a thread on a pull request in a different repository from the one she meant. The fix in Claude Code is to ask Claude to look up the review thread's ID again. Priya types, "Look up the ID of that review thread again, then send the reply." The same recovery step applies in the Claude Code CLI, the Desktop app and cloud sessions.